Because its monitoring stack is written in Rust, a smart thermostat maker built its own checker for Anthropic's access records and skips Anthropic's `axt-verify` binary. The maintainer plans to add new entry formats once they show up.

That is too late for the Access Transparency transparency log (beta, Compliance API). A self-maintained verifier needs two things before the log starts writing a new leaf version (a fixed set of entry fields):

- **The version's fields.** Version `0x02` has the 11 required fields of `0x01` plus the optional `user_profile_id`.
- **The rebuild rule.** Rebuild an event under each version whose fields include every optional field it has as a string (every version when it has none), and under no other. It verifies if the inclusion proof matches any one.

The Activity Feed and proof endpoints don't state a leaf's version, so the verifier relies on this rule.